**Sticky routing: trigger, duration and exemptions**

Sticky routing begins when a Claude API request falls back, provided it is a message thread create request or has no `thread`. For about an hour, later create requests for that conversation that include `fallbacks` might skip your requested model and go to the fallback model. None of those turns is stored, and every answered one resets the hour. Continue requests on a thread (beta) neither trigger sticky routing nor use it. Organizations or workspaces with zero data retention or customer-managed encryption keys are not subject to it.